While drafting a runbook, an incident commander at a media company reaches the step where an agent is misbehaving in a connected system and asks how quickly it can be cut off.

Claude Cowork has an org-wide off switch. A single toggle in Organization settings disables connectors, the links between the agent and other systems, for every user simultaneously, active sessions included. On Enterprise plans the same control surface offers narrower options before going to zero. Role-based access control (RBAC) can pull access from specific groups while others keep running, and per-connector controls can disable write operations on one integration without touching the rest of the deployment.

Jason Clinton, Anthropic's Deputy CISO, writes in his CISO guide to agentic AI that the right incident response plan has all three layers mapped out before they are needed.